# Worked example: suggest a Claude Code plugin to users of your SDK

A marketplace operator publishes `your-plugin` and wants Claude Code to suggest it once Claude has read a `package.json` that depends on the SDK's npm package, written here as `<SDK_PACKAGE>`. The `manifestDeps` relevance signal fits this case, because it looks at dependencies declared in package manifests.

**Step 1: write the plugin's entry in `marketplace.json`.**

```json
{
  "name": "your-plugin",
  "source": "./plugins/your-plugin",
  "relevance": {
    "signals": {
      "manifestDeps": [
        {
          "file": "[/\\\\]package\\.json$",
          "pattern": "\"<SDK_PACKAGE>\"\\s*:"
        }
      ]
    }
  }
}
```

**Step 2: read the two values.** Both are JavaScript `RegExp` source strings. Claude Code tests `file` against the manifest's path without regard to case, and tests `pattern` against the file's contents with case respected.

The `file` expression ends in `$` because the path is typically absolute, which calls for an anchor at the end, not the start. This signal doesn't normalize separators, so a Windows path contains backslashes; `[/\\\\]` accepts either separator. The `\\.` makes the dot literal. Every backslash in the regular expression appears doubled because the expression sits inside JSON.

**Step 3: validate before publishing.** In a shell, point the validator at the marketplace directory:

```bash
claude plugin validate ./my-marketplace
```

Each finding is printed with the path of the field it concerns. Unknown keys under `relevance` or `relevance.signals` come back as warnings, a `relevance` value that isn't an object is flagged, and a `signals.hosts` entry containing a scheme, port, or path is rejected. The last line is `Validation passed`, `Validation passed with warnings`, or `Validation failed`.